A toy company's administrator plans to cut the Claude conversation retention period on Monday. A developer still has an unfinished copy of older Claude Code transcripts and assumes old material will fade out gradually, or could be recovered later by raising the number.

Neither assumption is safe for local sessions (conversations on users' machines) in the Claude Enterprise Compliance API. A change to the organization's custom conversation retention period acts in two ways. The local session endpoints stop returning activity older than the current period as soon as the setting changes, so the cut takes effect for the developer on Monday. Separately, each captured message is stored for the period in effect when it was captured, so lengthening the period does not restore content that has already expired.

The copy should finish before the setting changes. Only periods set for chats or for all data matter here.